Fred, the Fireflies AI assistant that comes with the Fireflies connector for Claude, reads dozens of meetings at a time and compares what was said across them, according to the Fireflies listing in the Claude marketplace. The listing adds that Fred pulls in the apps a user has connected, such as Slack, Gmail and Notion, plus the user's calendar and the web.